**The BoldTrail Plugin for Claude: An Overview**

The BoldTrail plugin appears in the Claude marketplace with the tagline "Take action with BoldTrail". It links Claude to a user's BoldTrail account, which lets the user work their database by writing requests in plain language.

Real estate agents, team leads and brokers who already use BoldTrail are the intended audience. A BoldTrail account is a prerequisite, and the user signs in with that account.

Signing in also sets the plugin's boundaries. It recognizes only the contacts, offices and records associated with the user's BoldTrail account and role. Claude does not act under a separate identity: each action the plugin takes is performed as the person who signed in.

Contact records are a central part of the work. Through the plugin, Claude can look up contacts by name, status, tag or owning agent, and it can open any matching contact's full profile and timeline. It can also write to the database by adding new contacts, updating a contact's details and attaching notes.

Four functions are stated as unavailable:

- deleting contacts
- bulk messaging
- property listing search
- BoldTrail account settings

An agent can therefore add contacts and correct their details in conversation with Claude, but cannot remove a contact this way.